**Predict the outcome: six exercises on workflow runs**

Each exercise concerns dynamic workflows in Claude Managed Agents (beta, header `managed-agents-2026-04-01`). A workflow run executes a program that an agent wrote to direct many agents, each working in a thread.

1. *An agent in one of a run's threads wants its own run for a subtask.* It can't start one. That ability belongs only to the agent on the session's primary thread, so runs never nest.

2. *A session has finished 40 runs and has 3 open. The agent starts another.* The open-run limit, 10 by default, isn't reached, and nothing caps the number of runs across a session's life.

3. *Ten runs are open under the default limit, and seven are idle. The agent starts another.* The server refuses, because idle runs count. The agent's tool call gets an error, and you receive `workflow_run.error` with `error.type` set to `max_workflow_runs_error`.

4. *Twelve threads are mid-request when the session's budget is reached.* All open runs pause, yet each thread completes its request, so the run can go over by one request per working thread.

5. *That run stays paused for two days.* Its lifetime, 24 hours unless the agent chose another, keeps passing, so it can end with `timeout_error`. No event reveals a lifetime the agent chose.

6. *A run with a 90-character `name` lists 1,012 threads.* The name would reach you shortened to 64 characters, and a `description` is cut at 256, for phases too. The thread count is valid: a workflow starts at most 1,000 agents, but the server can rerun a failed agent on a new thread, and a run's threads are exempt from the session's child-thread limit.